An architecture diagram for a car-repair estimate app shows one double-headed arrow between Anthropic and the app's own bucket, and a teammate asks whether a single identity really handles both directions. The arrow should be split. The CloudFormation template for a customer-held Amazon S3 bucket under Claude Platform's Enterprise Frontier Safeguards (EFS) creates a role for writing and another for reading.

Inbound is `anthropic-efs-${RoleDigest}-ingest`, assumed with source identity `anthropic-efs-ingest`. It has `s3:PutObject`, `s3:AbortMultipartUpload` and `s3:ListMultipartUploadParts` under `slab/` and `media/`.

Outbound is `anthropic-efs-${RoleDigest}-read`, assumed with `anthropic-efs-read`. It has `s3:GetObject`, `s3:GetObjectVersion`, `s3:ListBucket` and `s3:ListBucketVersions` for `slab/`, `media/` and `slab-manifest/`.

Both sets of grants repeat for the same folders under `safeguards-data/`. A source identity is the purpose label on the session, and `RoleDigest` is the 20-character value unique to the stack's role names.